**Is `AnthropicFullAccess` the only way to let a person into the Claude Console on Claude Platform on AWS? I'd like to add console access to a role we've limited to one workspace.**

There are three ways to obtain `AssumeConsole`, the IAM action that opening the Claude Console requires. `AnthropicFullAccess` allows it through `aws-external-anthropic:*`. `AnthropicLimitedAccess` allows it only under a condition. A custom policy can grant `aws-external-anthropic:AssumeConsole` directly, so full access is not required.

Your particular role is the case to avoid, though: a role limited to one workspace should not have `AssumeConsole`. It doesn't hold the action by accident either, because `AssumeConsole` does not bind to a workspace ARN, and a wildcard Allow on that ARN leaves it out.